To build a list of nonprofit leads through web research, the places to check are grantmaker databases, state charity registries, and foundation 990 filings. Property management companies can be found through property records, apartment association rosters, and listing sites, and manufacturers through supplier directories, trade show exhibitor lists, and industry registries. Anthropic's Small Business plugin gives Claude these recommendations in the by-industry table of its lead-finder skill.